**One control, several events: following an attestation through OCSF**

Imagine a run of `org_security_control_attestation_updated` activities from Anthropic's Compliance API, all about the control `mdm_chat_required_organization`. After conversion to Open Cybersecurity Schema Framework (OCSF) 1.6.0, some attributes hold steady and others move with the `action`.

**What stays the same.** Each activity becomes an Entity Management event: `class_uid` is `3004` and `category_uid` is `3` (Identity & Access Management). The class describes an operation on a managed entity, and the entity in this case is the organization's attestation for a security control. It is described by `entity.type_id` `99` (Other), `entity.type` `Security control attestation`, and `entity.uid`, which is copied from `control`. All events in this run therefore share `entity.uid` = `mdm_chat_required_organization`. The attestation's end date, `review_date`, travels with each event in `entity.data.review_date` when it is present.

**What changes.** The `action` selects `activity_id`, and `type_uid` follows from `class_uid * 100 + activity_id`:

| `action` | Operation | Arithmetic | `type_uid` |
| --- | --- | --- | --- |
| `attested` | Create | 300400 + 1 | `300401` |
| `changed` | Update | 300400 + 3 | `300403` |
| `renewed` | Update | 300400 + 3 | `300403` |
| `cleared` | Delete | 300400 + 4 | `300404` |
| `lapsed` | Deactivate | 300400 + 11 | `300411` |
| anything else | Other | 300400 + 99 | `300499` |

The two Update rows collide, so the numeric codes cannot separate a change from a renewal. The original word is kept in `unmapped.action` for that reason.

If an activity in the run has an `action` outside the five named values, it takes the last row, and the converter also sets `activity_name` to that `action` value.